An operations director at a logistics company measures her AI rollout with one number: the share of tasks that people no longer touch. Every manual step that remains looks to her like a failure. Claude Academy's AI Fluency Framework Foundations course sets a different target through Delegation, the competency of deciding what to do yourself, what to do together with AI and what to let AI handle independently. In the AI Fluency framework, the goal of Delegation is not to automate everything. It is to create the most effective human-AI partnership for a given task or goal. The director can apply this by looking at each task separately and asking which division of work gives the best result. For one task AI may work independently, for another a dispatcher and AI may collaborate, and a third may stay with a person.